For writing tests, running them and debugging them with Claude, the Claude plugin marketplace lists a plugin that sets up version 0.26.1 of e2e. That package, written e2e@0.26.1, goes into Claude's plugin cache, and its MCP (Model Context Protocol) server is then started. The plugin that does this is called E2e, and its marketplace page is claude.com/marketplace/plugins/e2e.